**Q: I take it that when sources disagree on a Low-rated section, Brand Voice flags that as more urgent than a simple gap?**

Correct. In the Brand Voice plugin, which Tribe AI built for Claude Cowork, confidence ratings on generated brand guideline sections feed into open questions, and Low confidence sections should generate them. Low confidence plus a conflict becomes a High Priority open question. Low confidence plus a gap becomes Medium Priority. A Medium confidence section with a minor inconsistency produces a Low Priority question. Each open question comes with a recommendation that, if confirmed, would raise that section's confidence score.